A freelance illustrator in Oregon wants help sorting her business finances, but she wonders whether she needs a more expensive subscription first. She also works partly in a browser and partly in an installed app on her computer, and she wants to know if both will do.

For the Intuit QuickBooks plugin, which lets people work on their QuickBooks books in Claude, her subscription level is no obstacle. According to the Claude changelog of December 7, 2026, the plugin is available on every Claude plan. It is offered on web and desktop, which matches the two ways she works. The stated region is the US, and she meets that condition too. She can add it from Plugins in Claude and connect her Intuit account without changing plans.